# Design note: a monitoring service built on the Anthropic C# SDK

**Goal.** The service receives webhook events (notifications sent to an endpoint we run) and produces usage and cost summaries. This note records which SDK release introduced each input.

**Webhook events.** Three groups matter:

- `user_profile.program_status_updated` was added in 13.7.0 (2026-11-09), and the same release let organization webhook endpoints accept it.
- Events for external key failure and recovery came in 13.10.0 (2026-11-17).
- Events for external storage failure and recovery came in 13.13.0 (2026-11-23), which also put External Storage into the Admin API beta.

The last group sets our floor at 13.13.0.

**Reports.** Version 13.2.0 (2026-10-23) introduced usage and cost reports by dimension and marked the older reports as legacy, so new code uses the by-dimension reports. Filtering and grouping by parent organization followed in 13.7.0. That release added two models as well, `claude-fable-5-2` and `claude-mythos-5-2`.

**Billing errors to surface.** The dashboard should recognize what 13.10.0 added: `contract_spend_limit_reached` on messages, `user_profile_billing_not_authorized`, and the codes for linked billing refusals. The `billing_policy` request parameter from that release had beta support only, so we keep it out of the first version of the service.

**Out of scope.** We do not use message threads, which 13.2.0 also added. Nor do we use the additions of 13.14.0 (2026-11-24): Google-managed data controls for Google Cloud projects and user profiles, and support for compliance review cases, notices and items. Using any of those would move the floor up to 13.14.0.